An inline visual explainer from Claude, built inside a chat answer, can be turned into a quiz on request. Claude reuses the same panels, asks questions about what the visual shows, and after the user answers, tells them what they got right. With an orbit visual, the questions cover what happens at different points in the orbit.